Through the text editor tool, Claude acts on a code base directly instead of only suggesting changes. Developers who supply the tool in Messages API requests can build several kinds of products on it. It can be integrated into development tools or an IDE. It can power a code review system in which Claude reviews code and makes improvements, or a debugging assistant that helps diagnose and fix issues. File format conversion and workflows that document code automatically are two further uses.